The Zoom Scheduler "Get user" endpoint has two granular OAuth scopes: `scheduler:read:user` and `scheduler:read:user:admin`. This mapping appears in `skills/oauth/references/granular-scopes.md`, a reference file that pairs Zoom API endpoints with their scope strings. The file ships with the partner-built Zoom plugin, a Claude plugin for planning, building and debugging Zoom integrations, in the anthropics/knowledge-work-plugins repository on GitHub. "Get user" is the only endpoint in the Scheduler users table.